**Reading an organization's project tag keys in Python**

To see which project tag keys exist, a script using the Anthropic Python SDK makes a GET request to /v1/organizations/apps/project_tag_keys and gets back a `SyncPageCursor[BetaProjectTagKey]`; the beta method for this is `project_tag_keys.list(**params)`. When the key's ID is already known, `project_tag_keys.retrieve(project_tag_key_id)` fetches that single `BetaProjectTagKey` with GET on /v1/organizations/apps/project_tag_keys/{project_tag_key_id}. No create, update or delete method for a key appears in the SDK reference.

```python
tag_keys = client.beta.organization.apps.project_tag_keys
page = tag_keys.list(**params)
one_key = tag_keys.retrieve(project_tag_key_id)
```